**I just added the Microsoft Ads by Markifact plugin to Claude and honestly I'm a bit lost. Does it come with anything that shows a newcomer how it works?**

It does. The Microsoft Ads by Markifact plugin includes a component named `getting-started`, which is meant for onboarding or for guidance on the plugin's workflow. It teaches you how to use the Markifact plugin to discover and run marketing operations, how to select connections and accounts, and how to work with files. The plugin's other component, `microsoft-ads`, is the one for working with Microsoft Advertising (Bing Ads) itself, while `getting-started` covers how to use the plugin.